**First time wiring this up. Can someone show me a sample success response from my token endpoint for a Claude Managed Agents agent?**

Here is what an OAuth authorization server returns after a workload authorization grant passes verification. The grant is the short-lived JWT that Anthropic sends on behalf of a Claude Managed Agents agent, and the feature is in beta and available by request.

```json
{
  "access_token": "eyJhbGciOiJSUzI1NiIs...",
  "token_type": "Bearer",
  "expires_in": 300,
  "scope": "tickets:read"
}
```

The token value is shortened here, and `300` and `tickets:read` are example values. No refresh token appears, because Anthropic renews access by signing a new grant. The access token's audience should be limited to the request's `resource` value.